**Which scan `content_scan` describes**

The `content_scan` field of a Plugin object in Anthropic's Plugins API holds the content scan of the served Plugin version. Once any scan of that version has completed, the field describes the newest completed scan, and it keeps doing so even while a later scan runs. There is one exception: while the scan outcome cannot be read, `content_scan.status` is `errored` instead. The Plugins API is limited to Claude Enterprise organizations and excludes Claude Console organizations and those with HIPAA readiness enabled.